**Q: My Claude Code style mod works on messages in the Desktop app, but code blocks and permission prompts look the same as before. Is that a bug?**

That's expected. The `style` object a mod passes to `$.theme.set` reaches only the parts of the Code tab named by its five keys: `Text`, `Heading`, `UserMessage`, `AssistantMessage`, and `ToolUse`. Those cover message words, headings in Claude's replies, your messages, blocks of text in Claude's replies, and tool call rows.

Other parts keep the app's look, such as permission prompts, the questions Claude asks in a dialog, code blocks, and the prompt box. The style also stays within the Code tab, on Claude Code v2.1.329 or later: the terminal, the VS Code extension, and the mobile app show messages without it.